**Competitor `efficacy` and `safety` in asset-comps**

`efficacy` and `safety` are two parts of each competitor record in `findings.json`, the research file of the asset-comps skill in Anthropic's anthropics/life-sciences repository. An `efficacy` entry records the primary endpoint, the population and line of therapy, the comparator, the result (specific numbers with a confidence interval, CI, if available), the trial (NCT number or trial name) and whether it was head-to-head. The `safety` object records the trial or label, population, comparator, key adverse events with incidence, and `black_box` status:

```json
"key_aes": [{"ae": "[name]", "incidence": "[X%]"}],
"black_box": "[true/false/none]"
```